A person who started a task in Claude Cowork without changing the model would, as of July 16, 2026, have been using Claude Sonnet 5. Anthropic named that model as the default at the time its article on the subject was published. Running the task on Claude Fable 5 instead requires choosing it, because Claude Cowork does not use it by default.